**The "apply the change" step for MCP tunnels that use your certificate**

"Apply the change" is the fourth and final step in deploying a corrected domain or ID on a Claude Enterprise MCP tunnel with your own server certificate. It follows the certificate check, any renewal, and the correction of added hosts. On Kubernetes, you apply the change in the cluster. On Docker Compose, you apply it on each host whose `.env` or token changed, finishing one host before starting the next. Afterward, test the tunnel with a tool call.